**I noticed a listing for a rebroadcast of "Claude in Microsoft Foundry: Tool Integrations in Practice." Am I right that it was a recording of an earlier session rather than a fresh live presentation?**

That's right. The rebroadcast was billed as a pre-recorded event, replaying the session originally given on 3 September. The live part was the chat: the listing said Anthropic team members would be there to answer attendees' questions while the recording played. The session itself covers the tool integrations for Claude in Microsoft Foundry hosted on Azure, presented by Amanda Wong of Anthropic and Haoran Cheng of Microsoft, and it is now listed as on demand.